**Anthropic support says our customer's Claude organization is suspended. What do I do with their stored tokens meanwhile?**

Keep the refresh token and leave the customer linked. In Claude Platform OAuth Linked billing, which is in beta, a suspended organization makes refreshes at `auth.claude.com` return `invalid_grant`, but the refresh token works again after the suspension ends. Stop sending it for now, as with any `invalid_grant`, and don't unlink the customer or delete the token.

You did the right thing by asking. The `invalid_grant` response doesn't reveal whether a suspension, an expired token or an ended connection caused it. Anthropic support, or your Anthropic account team if you have one, can tell you whether a suspension is the cause.